`inferenceBedrockSsoRoleName` is a managed-configuration key of Claude Desktop on 3P (third-party), shown in the app as "AWS SSO role name". It is a string, available since version 1.6259.0, and it names the IAM Identity Center permission set that lets users run Claude in the AWS account set in `inferenceBedrockSsoAccountId`. The permissions that the set needs depend on the service:

- Bedrock: `bedrock:InvokeModel*`
- Claude Platform on AWS: `aws-external-anthropic:CreateInference`, `sts:GetWebIdentityToken` and `sts:TagGetWebIdentityToken`

By default, a value delivered by a bootstrap server applies only after the user approves it, unless machine-scoped device management set that server's address.